On her second week at a telehealth scheduling startup, Mei inherits a Windows desktop client that never gets past sign-in to Zoom. She has no idea where to look first.

The Zoom plugin's Windows Meeting SDK authentication guide lays out four troubleshooting steps, in this order:

1. Check the JWT (JSON Web Token) by printing its length and a short preview.
2. Verify what `SDKAuth` returns: `0` (`SDKERR_SUCCESS`) means wait for the callback, and non-zero is an immediate error that points to the JWT format.
3. Confirm that the `onAuthenticationReturn` callback fires by logging on its first line; silence means the app needs a message loop.
4. Test the network before `SDKAuth`, by trying to access zoom.us or checking the internet connection.

Mei starts with the token and works down the list.